A product lead at a travel agency has written careful instructions for a booking assistant, telling it to ignore anything suspicious that customers type. She asks whether that is enough, since the assistant should be able to spot a trick on its own.

Anthropic's guide "Zero Trust for AI agents" advises against relying on the agent for this. It states: "Agents cannot reliably distinguish between legitimate instructions and malicious payloads embedded in user input." A payload here is harmful content carried inside an ordinary-looking message.

The guide's answer is input validation, which works as an external filter. The check sits outside the agent and rejects suspicious content before the agent processes it. For the booking assistant, customer messages would pass through a separate screening step first, and anything that step rejects would never reach the agent.